**I found `sessions.resources.update` in the SDK. Can I use it to point a live Claude Managed Agents session at a different GitHub repo?**

Not for that purpose. Repositories mounted as `github_repository` resources are attached for the lifetime of the Managed Agents session. To change which repositories are mounted, create a new session with `client.beta.sessions.create` and list the repositories you want in its `resources` array, one entry per repo.

The `client.beta.sessions.resources.update` call does have a use on a running session with a mounted repo: rotating that repository's `authorization_token`, the GitHub Personal Access Token used for git access. So the credential can be swapped mid-session, while the set of mounted repositories is fixed when the session is created.